# How to exercise every MRTR shape in the MCP Inspector

Multi-round tool results (MRTR) are the modern-era (2026-07-28) MCP mechanism by which a tool returns `input_required` and the client retries the call after answering. These steps run all seven shapes locally.

**1. Build the Inspector's test servers.**

```bash
git clone https://github.com/modelcontextprotocol/inspector
cd inspector && npm install && npm run build
cd clients/web && npm run test-servers:build && cd ../..
```

**2. Start the showcase server from the repo root.** It prints its URL on stderr.

```bash
node test-servers/build/server-composable.js --config test-servers/configs/mrtr-showcase-http.json
```

**3. Choose the era.** The Inspector defaults to `legacy`, so set **Protocol Era** to `modern` in the web client's **Server Settings** before you connect.

**4. Call the tools that ask for input.**

- `mrtr_confirm` elicits once.
- `mrtr_two_step` elicits twice, with `requestState` threading the two rounds.
- `mrtr_sample` sends its embedded sampling request to the Sampling panel.

The Inspector handles MRTR manually, so expect a round to wait at the pending-request modal with an `input_required` tag. Answering there retries the original request.

**5. Call the special cases.**

- `mrtr_roots` embeds `roots/list`. No modal opens, because the answer comes silently from your configured roots.
- `mrtr_edge` produces one round with only `inputRequests` and then one with only `requestState`.
- `mrtr_empty` elicits once and completes with a result that has no `content` and no `structuredContent`.
- `mrtr_loop` never completes. The client stops when it hits its `MRTR_MAX_ROUNDS` limit.

**6. Read the transcript.** Open the Protocol tab, where the `tools/call` rounds of one exchange are grouped as a single MRTR conversation instead of appearing as unrelated calls. Other traffic is left outside that group.